Imagine a backend service that calls Claude on behalf of several workspaces using one Developer API key. Each of its Claude API requests must say which workspace it is for, and it does so in the `anthropic-workspace-id` header. This requirement comes with choosing **Organization** in the Claude Console when the key is created. **Organization** is the multi-workspace value of the setting that defines where a key works, called **Scope**.